A ski resort's operations agent logs a note for every lift inspection and snow report, and the count has passed nine thousand. Some notes are obsolete, while others hold scraps of the same topic. The developer wants room before writes start failing.

These notes live in a Claude Managed Agents memory store (beta), which accepts no new memories once it holds 10,000. Two tools shrink the collection ahead of that point. For obsolete or duplicate entries, call `DELETE /v1/memory_stores/{memory_store_id}/memories/{memory_id}`: `client.beta.memoryStores.memories.delete()` in TypeScript, `client.Beta.MemoryStores.Memories.Delete()` in Go and C#. In Python, with `mem` as the memory and `store` as its store:

```python
client.beta.memory_stores.memories.delete(
    mem.id,
    memory_store_id=store.id,
)
```

For scattered scraps, run a dreaming session, which consolidates fragmented content. Its result goes into a separate new store, so sessions need switching over to that one afterwards.